Claude Security offers three ways to export findings into your own tracking and notification systems: the Claude Security API, the Claude Security connector (MCP), and webhooks. Findings are the vulnerabilities that its scans report in a project's repositories. The API and the connector can list and read findings, while webhooks push new-finding events out. Claude Security is available in beta on Enterprise plans.